**Q: I came across `anthropic_beta_bedrock_memory` while browsing Anthropic's Terraform provider. What does it actually represent?**

It is a data source that represents one memory, which is a text document at a path inside a memory store. The store holds the memory, and the path, such as `/projects/foo/notes.md`, locates the document within that store. The data source exposes read-only attributes such as `content`, `path` and `created_at`.

`anthropic_beta_bedrock_memory` belongs to the Anthropic Terraform provider, which manages an Anthropic organization and its Claude Managed Agents resources as code. The only official source address for the provider is `anthropics/anthropic`. The provider is in public beta, and Anthropic notes that there may be breaking changes that require updates to your configuration.